A nonprofit's grants coordinator recognizes a strong proposal at a glance but stalls when asked to write down grading criteria. She does have last year's best proposal saved.

That document is her starting point for Outcomes in Claude Managed Agents (beta), the feature in which a grader agent checks a writer agent's artifact against a rubric, a text defining what "done" looks like and how to verify it. The Claude Cookbook Outcomes guide (May 3, 2026), whose example runs `claude-sonnet-5-5` by default, recommended three steps for anyone without a rubric. She hands Claude a known-good example of the artifact, asks it to analyze what makes the example good, and turns that analysis into criteria. According to the guide, this reliably beats writing criteria from a blank page.

The resulting criteria should still be checkable and more specific than the task the writer receives.